The `env` block of a GitHub Actions job that runs `ant apply` (the `ant` CLI command that syncs Claude API resources from files) carries the Workload Identity Federation settings:

```yaml
env:
  ANTHROPIC_FEDERATION_RULE_ID: fdrl_...
  ANTHROPIC_ORGANIZATION_ID: 00000000-0000-0000-0000-000000000000
  ANTHROPIC_SERVICE_ACCOUNT_ID: svac_...
  ANTHROPIC_IDENTITY_TOKEN_FILE: /tmp/gha-jwt
```

In order, the variables name the federation rule, the organization by its UUID, the service account, and the path of the file that will hold the job's identity token. The block only refers to the rule and the service account, so create both before the workflow runs.